The office administrator at a multi-advisor firm set up who can see what in the company's portfolio and client systems. Now several colleagues want to connect those systems to Claude, and he asks whether the connection would ignore the access levels he arranged.

Orion's marketplace listing for the Orion plugin answers this in one sentence: "The plugin respects your existing Orion and Redtail permissions." The Orion plugin connects Claude to Orion Connect, Orion's portfolio accounting solution, and to Redtail, Orion's CRM, so the statement covers permissions on both sides. By Orion's account, the permissions a user already holds in Orion and in Redtail are the ones the plugin honors when that user asks Claude for a meeting agenda, a pipeline read or a report review. This is Orion's own claim about its plugin.